A process may live only in someone's head, ownership may need clarifying with a RACI matrix (Responsible, Accountable, Consulted, Informed), a handoff or audit may call for a standard operating procedure (SOP), or the exceptions and edge cases of how work actually gets done may need capturing. These four situations are the stated use cases for process-doc, a skill in the Operations plugin that Anthropic publishes in the GitHub repository anthropics/knowledge-work-plugins.